**Leaving `fallbacks` off a retry that redeems a token**

A retry that redeems the token from a refused Claude request must not set `fallbacks`, because the two can't appear together. Take `fallbacks` out of the request before sending it. This restriction is part of fallback credit, the beta (`fallback-credit-2026-07-01`) that credits cached input on such retries, and a request that breaks it gets a 400 with the following message:

```text
fallback_credit_token: cannot be combined with `fallbacks`
```